Only one of the eight tools in the license list of the PDF skill's REFERENCE.md (research-agent demo, anthropics/claude-agent-sdk-demos) is GPL-licensed. Seven of them, pypdf, pdfplumber, pypdfium2, reportlab, qpdf, pdf-lib and pdfjs-dist, appear with BSD, MIT, Apache or Apache/BSD entries. The remaining one carries the GPL-2 License, and that tool is poppler-utils.